# A day with three background sessions

**Morning.** Priya runs `claude agents` to open agent view, the research preview screen in Claude Code that manages background sessions. She dispatches a bug fix, a pull request review and a flaky-test investigation, then switches to another tab. The agent view tab is titled `claude agents`, which tells her no session is waiting on her.

**Mid-morning.** That title changes to `2 awaiting input · claude agents`. The count is shown in the terminal tab title for as long as agent view is open. She returns and answers both sessions.

**Before lunch.** The review turns out to be unnecessary, so she presses `Ctrl+X` on it, and `claude stop` would have had the same result. Its icon goes grey, the color of the Stopped state. Grey would also appear if the process had been ended from outside Claude Code, or if the session had ended while the background service was off.

**Lunch.** She quits agent view and closes her shell. The other two sessions carry on, because a separate supervisor process runs them and they need no open terminal. Starting a new interactive `claude` session later does not interrupt them either.

**Afternoon.** Her laptop sleeps during a train ride. On wake, the session processes resume, and the supervisor reconnects to them without treating the gap as idle time. Session state is stored on disk, so an auto-update or a supervisor restart would not have erased it.

**Evening.** The flaky-test investigation is still working. Priya puts the laptop to sleep and does not power it off, because shutting down stops running sessions while sleep preserves them.